A button that messages Claude from an MCP App has three outcomes to report, each with its own text: "Continue in the conversation." when there's no error, "Claude didn't take the request." when `isError` is true, and "The request couldn't be confirmed." when the promise rejects. A click handler that wraps `app.sendMessage` in try/catch tells them apart. The TypeScript below runs in the view, the app's rendered UI, whose HTML includes `<button id="plan">` and an `id="status"` element.

```ts
import { App } from "@modelcontextprotocol/ext-apps";

const app = new App({ name: "Shopping list", version: "1.0.0" });
await app.connect();

document.querySelector("#plan")?.addEventListener("click", async () => {
  let message;
  try {
    const { isError } = await app.sendMessage({
      role: "user",
      content: [{ type: "text", text: "Plan three dinners from milk, eggs, rice, and spinach." }]
    });
    message = isError ? "Claude didn't take the request." : "Continue in the conversation.";
  } catch {
    message = "The request couldn't be confirmed.";
  }
  const status = document.querySelector("#status");
  if (status) status.textContent = message;
});
```